**Budgeting for a repeated prompt prefix**

When many requests to Claude Haiku 5.5 share the same long instructions, storing those tokens and reading them back each have their own price. For a prompt of up to 100,000 tokens, a 5-minute write costs $0.125 per million tokens, a 1-hour write costs $0.20, and a read costs $0.01. Beyond 100,000 tokens, the figures rise to $0.625, $1, and $0.05 in the same order. The Claude Platform feature billed this way is prompt caching.